One account should come out of a successful trial of sign-up from your connector (beta). The first pass creates it through **Connect** and **Continue with Claude**, showing the pages you saw on your test server. Two more passes, each after logging out of your product, should return to it. One repeats **Continue with Claude**. The other picks **Use a different login**, lands on your login page and uses your Claude sign-in button. Both begin with **Test again** on the connector's claude.ai test page. Afterwards, remove the connector from Claude, delete the created account and log out.